# Troubleshooting: my Claude Code self-hosted runner exited

**Applies to:** Claude Code self-hosted environments, in public beta on Team and Enterprise plans. The runner is the `claude self-hosted-runner` process that polls Anthropic for cloud sessions and executes them on your host.

**Symptom:** The runner process is gone. Read its log and match the message.

### `[runner:exit] account workload drained — exiting`

This exit is intended. A runner stops once it is no longer running any session. Two situations that lead here call for different responses:

- **You archived or deleted the session.** Nothing needs repair, so start the runner again.
- **The session failed to start.** Fix the cause first and only then start the runner again. A git error containing `could not read Username for` followed by your git host's URL, for example, means the runner had no HTTPS credentials for that host.

### `[runner:fatal]` with `runner record gone server-side`

The runner was out of contact with Anthropic for a while, which can happen when the host sleeps. A runner in that state can exit the next time it reaches Anthropic. Start it again.

### `poll auth failed`

Two causes produce this text, so ask whether an Owner recently revoked the environment secret, the key that runners start with.

- **The old secret was revoked.** Every runner that started with it fails its next authenticated poll and exits. Start the runner with the new secret, or let your orchestrator restart it.
- **No revocation took place.** The message can also appear on a `[runner:fatal]` line after the runner lost contact with Anthropic for a while. Starting the runner again is the fix.